**`custom_tool_use_id`**

`custom_tool_use_id` ties a `user.custom_tool_result` event to the call it answers in Claude Managed Agents (beta). Its value is the ID of the `agent.custom_tool_use` event, which carries the tool's name, its input and the `evaluated_permission` outcome. When the call is allowed, run the tool in your own system and send the output as `content`. Java names the parameter `customToolUseId`, PHP `customToolUseID`, and C# and Go `CustomToolUseID`. In this Python example, `call_tool` is your function:

```python
client.beta.sessions.events.send(
    session.id,
    events=[
        {
            "type": "user.custom_tool_result",
            "custom_tool_use_id": event.id,
            "content": [{"type": "text", "text": call_tool(event.name, event.input)}],
        },
    ],
)
```